**Using an access program grant on a cloud account**

Suppose a team depends on a restricted model and its organization is leaving Claude Enterprise for Claude Desktop on 3P (Claude Desktop on a provider such as Amazon Bedrock or Microsoft Foundry). The organization could drop that usage, or hold on to a few Claude Enterprise seats for the team, or enable the access on its cloud account. For the last route, an organization with an access program grant must plan for the lead time, then link its cloud account and switch access on in the place built for it, the Verification Portal.